Four requests sit in the backlog of a school-office tool. Staff want details lifted from photographed permission slips, parent messages filed under absence, transport or fees, a weekly attendance summary with fixed sections, and an endpoint whose replies the mobile app can consume.

All four match typical uses of structured outputs on Claude Platform, the feature that makes Claude's responses follow a schema so code can parse them:

- The slips are data extraction, which applies to text or images.
- The messages are content sorted into categories.
- The summary is a structured report.
- The endpoint is API response formatting.

The mechanics are the same each time. The developer writes one schema per job, as a JSON schema or as a type in the project's language, and sends it in `output_config.format` to a supported model such as `claude-opus-5-6`. The JSON comes back in the response's text content block.